**The Documents folder that is really in OneDrive**

An analyst on Windows keeps reports in a Documents folder that IT redirected to OneDrive. Her administrator allowed `~/Documents` for Claude Desktop projects, yet she cannot select her folder.

In Claude for Government, the **Allowed workspace folders** setting on the **Config** page lists the folders members can pick as a project folder in Claude Desktop. On Windows, `~/Documents` in that list refers to the local Documents folder in the user profile, not one redirected to OneDrive. To allow the redirected folder, the administrator writes the entry with a variable such as `%OneDriveCommercial%` or `%OneDrive%`.

For Code sessions and other work that creates many files, it is worth also listing a local folder that is not synced, such as `~/ClaudeWork`.